`REVIEW.md` is the file that gives review-only instructions to Code Review, the pull request review feature of Claude Code. Setting it up takes three steps: add the file at the root of the repository, merge it, and then protect the default branch. The last step matters because some `REVIEW.md` instructions need the root file on a protected default branch.